`report.html#tab=summary` opens the Summary tab of the full report viewer for a `/claude-api hillclimb` run on a Claude-powered app. That tab is the per-round status table in sortable form, and the diff drawer showing a round's change is one click away. The lite report offers less, displaying the primary metric only. When the lite report is in use, the markdown status table is what carries the guardrail, perf, `$/run` and `spend` columns.